When the stoppage log fails to arrive overnight, a quality engineer worries that her good-parts figure will disappear from the trend chart along with everything else. The worked example in the pulse day record contract shows otherwise. That contract, from the claude-for-manufacturing plugin in Anthropic's claude-plugins-official repository, defines the daily row per site that the dashboard's trend panel reads. In the sample record for 31 August, the downtime export did not land:

```yaml
record_key: Fairview_2026-08-31
oee: null
quality: 0.981
downtime_minutes_total: null
```

The trend shows a gap on that day for downtime and for OEE (overall equipment effectiveness), since no downtime export meant no availability figure. Quality still gets a plotted point, because it could be computed without that export, using the convention "good ÷ (good + scrap); no rework column". A missing export therefore does not blank the whole day.